**Building a dashboard row for each workflow run in Managed Agents. What can I fill in the moment a run appears?**

Use the `workflow_run.created` event. In Claude Managed Agents (beta), it announces a dynamic workflow run, which is a job the agent starts for work with many pieces, and it gives you four fields:

- `workflow_run_id` is the run's identifier and starts with `wrun_`.
- `name` is either written by the model or assigned by the server.
- `description` is `null` when the workflow gives none, so your row needs to handle an empty value.
- `phases` holds the phases that the workflow declares.

Leave the status column blank for the moment. A status event follows `workflow_run.created`, and that event is the one that tells you what state the run is in.